`GET /v1/organizations/plugins/{plugin_id}/shares` is the only endpoint of the shares resource in the Plugins API, which Claude Enterprise organizations call with an Enterprise Admin API key. It shows who a member has shared their own plugin with. The resource is read-only, so the API offers no `POST` or `DELETE` counterpart for adding or removing a share.